`billing_policy` is the part of a Claude API request that determines whether the Linked billing beta header is required. A request that sends `billing_policy` needs the beta header `user-profiles-billing-2026-10-01`, while a request that doesn't send it needs no such header. Linked billing lets a customer's Claude organization pay for an app's usage, and its listed platform is the Claude API, with beta availability.